For years, a developer named Ingrid has run her alert-triage scripts with an API key that never expires. Her organization has now been approved for advanced security work with Claude, and she wants to point those scripts at the newly enabled workspace in Claude Console.

A long-lived key won't meet the rules of the Cyber Verification Program (CVP), which restricts API keys in Console workspaces by tier:

- **Defense Access, until February 28, 2027:** only API keys that expire within seven days are allowed.
- **Defense Access, after February 28, 2027:** API keys aren't allowed.
- **Red Team Access and Specialized Access:** API keys must be turned off.

Ingrid's team holds Defense Access, so for now she can use keys that expire within seven days, and she must stop relying on keys by that date. A workspace that doesn't meet the requirements stays inactive.